For analytics work on Threads, such as looking at post and account insights, following follower growth, breaking down an audience, attributing links, testing content, or reporting on organic performance, the Claude marketplace lists a plugin whose skills address each of these areas. Automations.app is the developer, and the plugin's full name is Threads Insights - Automations.app.